**PHP, Claude API: shortest correct way to print refusal details?**

Test two things before reading anything: that the message's `stopReason` equals `'refusal'`, and that `stopDetails`, the structured object describing the refusal, is not null. With the Anthropic PHP SDK it looks like this, where `$message` is the response returned by a messages `create()` call:

```php
if ($message->stopReason === 'refusal' && $message->stopDetails !== null) {
    echo $message->stopDetails->category;
    echo $message->stopDetails->explanation;
}
```

The first condition selects refused responses. The second confirms that there is an object to read from. Inside the block, `category` gives the classification of the refusal and `explanation` gives the accompanying description.